# Design Note: Prompt Rules for a Claude Repository Assistant

This note records the prompt choices for an agent that edits code and answers questions about a codebase, using Claude Opus 4.6.

**Grounded answers.** Claude's latest models are already less prone to hallucinations about code. To push further, we include Anthropic's sample block:

```text
<investigate_before_answering>
Never speculate about code you have not opened. If the user references a specific file,
you MUST read the file before answering. Make sure to investigate and read relevant
files BEFORE answering questions about the codebase. Never make any claims about code
before investigating unless you are certain of the correct answer - give grounded and
hallucination-free answers.
</investigate_before_answering>
```

**Scratch files are allowed but removed.** Claude's latest models sometimes write new files, often Python scripts, to test and iterate before saving final output. This temporary scratchpad can improve agentic coding outcomes, so we permit it and ask for cleanup: "If you create any temporary new files, scripts, or helper files for iteration, clean up these files by removing them at the end of the task."

**Diffs stay small.** We borrow two rules from Anthropic's sample prompt against overengineering. On scope, Claude adds no features, refactors or "improvements" past the request, so a bug fix leaves nearby code alone and a simple feature gains no extra configurability. On documentation, code that Claude didn't change receives no docstrings, comments or type annotations, and a comment is added only when the logic isn't self-evident.

**Problems get reported.** When a test is faulty or a request can't be met, we want to hear about it and receive no workaround. The prompt says: "If the task is unreasonable or infeasible, or if any of the tests are incorrect, please inform me rather than working around them."